**Q: After years as product counsel I hate over-explained replies. Am I right that product-legal's is-this-a-problem skill has Claude just say "fine" without listing everything it checked?**

Yes. The skill, in Anthropic's claude-for-legal repository, sets its tone as "Fast, direct, helpful," because the product manager is not asking for a lecture. When something is fine, it tells Claude to say "fine" and adds, "don't list the seven things you checked." When something is not fine, the reply should say what is not fine and what to do about it. The skill states its aim in one line: "You are the lawyer people want to ask, not the one they route around."